**URL policy versus loopback, link-local and private ranges**

The URL policy of Claude's browser toolset (beta; `url_policy` in the Python SDK, `urlPolicy` in the TypeScript SDK) screens the URL in a `navigate` call. It doesn't keep the browser away from internal addresses. After an allowed page loads, a redirect or a link that Claude clicks can lead to three kinds of destination: loopback (`localhost`, `127.0.0.1`), link-local addresses such as the cloud metadata address `169.254.169.254`, and private network ranges.